Editing a stored agent in the Claude Managed Agents beta, for example by updating it with a different system prompt, moves a counter on that agent forward. The counter begins at 1 when the agent is created and rises with every update that changes the agent. In the agent's JSON it appears alongside `created_at` and `updated_at`, under the field name `version`.